# The agent loop behind Claude's browser use tool

The browser use tool on the Claude API lets Claude navigate, read and interact with webpages in a browser that your application runs. It works as an agent loop inside your application. Claude asks for browser operations by returning calls to member tools, the individual tools in the toolset such as `navigate` or `read_page`. Your executor, the code that drives the browser and produces tool results, carries them out. Your application sends the results back, and the cycle repeats until Claude answers the user in text.

The loop begins with a Messages API request whose `tools` array contains the `browser_toolset_20260801` entry. Other tools may be listed next to it. The request also needs a user prompt that calls for working with webpages, such as "Open example.com/docs and tell me how to get started."

When Claude wants to act, its response has a `stop_reason` of `tool_use`, and the assistant turn holds one or more `tool_use` blocks. A turn with several of them is called a batch action. Searching a site is a typical case: `left_click` on a search box, then `type` to enter the query, then `key` to press Enter, all within one turn.

Once the executor has run those calls, Claude reads what came back. The results can include page text, accessibility trees, screenshots and tab state. Two outcomes are possible at this point. If Claude needs more, it issues further member calls, and your application runs and answers them just as it did the first set. If the task is complete, Claude writes a text response for the user and the loop ends.